**One survey PDF, uploaded twice, answers differently**

A drone surveying firm's pilot uploaded the same "Internal" site report to a claude.ai chat and to a project. The developer's lookup shows the classification for the first copy and nothing for the second, so she opens a bug against her own code.

Her code is fine. In the Compliance API, Get file metadata and the `files` entries of Get chat messages can show Microsoft Purview sensitivity labels for files in chats. For project files, `purview_sensitivity_labels` is always `null` or absent in those two places. The blank says nothing about the file, which can still have a label.

For the project copy, she should check the Activity Feed, where the `claude_project_file_uploaded` and `claude_project_document_uploaded` activities might show the label. Labels are in beta for Claude Enterprise organizations, and some organizations don't get them.